**I assumed each agent in Claude Managed Agents gets its own private memory that no other agent can see. Is that how it works?**

No, memory isn't confined to one agent. In Claude Managed Agents, memory stores, which hold the files an agent remembers, can be shared across multiple agents, and stores can carry different access scopes. Anthropic gives an example: an org-wide store might be read-only, while per-user stores allow both reads and writes. In that arrangement, agents could draw on shared organizational memory without changing it and still save what they learn into a particular user's store. These scoped permissions are part of the built-in memory that Anthropic released in public beta.